Recommended Actions, a part of the review produced by the metrics-review skill in Anthropic's Product Management plugin, lists specific next steps based on the analysis. They come in four types. Investigations dig deeper into a concerning trend. Experiments test hypotheses about what could improve a metric. Investments double down on what is working. Alerts monitor a metric more closely.